In Claude in Microsoft Foundry, the US Data Zone Standard deployment type keeps inference within the United States. Deployments hosted on Azure can use it. It is the Foundry counterpart of `inference_geo: "us"`, the setting that requests US-only inference on the Claude API, and it carries the identical 1.1x pricing multiplier. Usage that would be rated at $100 under standard Claude prices is therefore rated at $110 on a deployment of this type.